While reviewing collected logs, a site reliability engineer named Ingrid notices a gap in a Claude Code runner's output and a `[runner:log]` line ending `was paused or too slow`. Her instinct is to restart the runner, the process that executes cloud sessions in her company's self-hosted environment (public beta on Team and Enterprise plans).

No restart is needed, because the runner kept running. The line names either the stdout or the stderr stream. Until that stream was read again, the runner discarded all but the stream's newest 256 KiB of lines, which explains the gap in what her collector received.

The missing output may still be available. If the runner was started with `--log-file`, which captures both streams, Ingrid can look in that file for the discarded lines.